Which cloud will host it next year is still undecided for a parcel-locker company's maintenance planner. Today it calls the Claude API directly, using packaged procedures in both single requests and an agent. The architect needs to know whether a move to AWS or Google Cloud would remove either route.

The packaged procedures are Agent Skills, bundles of instructions and resources that Claude uses when relevant. On the Claude API, Claude Platform on AWS, and Claude Models on Google Cloud (Anthropic managed), Skills are available through both the Messages API and Managed Agents, for all models.

With the Messages API, a request lists each Skill's `type` and `skill_id` in `container.skills` and includes the code execution tool. With Managed Agents, skills go in the agent's `skills` array or load from a GitHub repository mounted on the session. Both routes remain open on any of the three.